When a hotel's kitchen closes at night, the concierge chatbot should stop offering room service, even in chats that began hours earlier. The team's first idea is to swap in a night-time system prompt, but on a Claude model with preserved thinking, changing the system prompt can make the earlier thinking invalid and can bring a 400 error.

The Claude API offers another route on models that accept system messages. The top-level system prompt stays identical on every request, and the new instruction travels as a message with `role: "system"` added to the conversation:

```json
{
  "role": "system",
  "content": "The kitchen is closed. Stop offering room service."
}
```

Claude treats this message as coming from the operator, meaning the hotel's developers, not the guest. Because nothing sent earlier was altered, the thinking already in the chat stays valid.